A reader writes: "I've found fragments of the advisor tool setup for Go here and there, and I learn best from one whole request. Can someone put the pieces in a single call?"

Here is the full Claude API call with the Go SDK. The advisor tool is in beta, so it uses the beta client and types:

```go
response, err := client.Beta.Messages.New(ctx, anthropic.BetaMessageNewParams{
    Model:     "claude-sonnet-5-6",
    MaxTokens: 4096,
    Tools: []anthropic.BetaToolUnionParam{
        {OfAdvisorTool20260301: &anthropic.BetaAdvisorTool20260301Param{
            Model: "claude-opus-5-6",
        }},
    },
    Messages: []anthropic.BetaMessageParam{ /* ... */ },
    Betas:    []anthropic.AnthropicBeta{anthropic.AnthropicBetaAdvisorTool2026_03_01},
})
```

The outer `Model`, `claude-sonnet-5-6`, is the executor, meaning the top-level model of the request. The inner `Model`, `claude-opus-5-6`, is the advisor. Fill `Messages` with your conversation. The tool runs server-side, so you return no `tool_result` for it. An advisor that is not >= the executor produces a 400.